**`limit=1` gave me two workspace memberships for a service account. Bug?**

That is expected behavior of the Claude API's beta List Workspaces For Service Account endpoint (`GET /v1/organizations/service_accounts/{service_account_id}/workspaces`). A service account with no explicit default-workspace membership has an implicit one, marked `implicit: true`, which comes first on the first page. With `limit=1`, that first page may return up to 2 entries: the implicit entry and one explicit membership. The extra entry is there so that a pagination cursor can be derived. Code that assumes exactly one item in `data` on the first page should allow for two.